Entering receipts into an accounting program, working in a design tool or internal company app that has no connector, or carrying figures from one program into another may fit neither of the faster routes in the Claude desktop app. Those routes are connectors, which link Claude to tools like email and docs and are usually tried first, and the built-in browser panel, tried next. When both are unsuitable, Claude clicks through step by step with the screen, mouse, and keyboard. That slowest option is computer use, which is in beta and is turned on in Settings.